Activity in Scribe is handled from Claude by a set of three tools. Their names point to searching one's own activity (`search_my_activity`), reading activity steps (`read_activity_steps`) and creating a Scribe from activity (`create_scribe_from_activity`). The Claude marketplace listing that provides these three activity tools is Scribe MCP.